**Q: I heard that morning-plant-pulse won't rank "Other" as a downtime cause, even when lots of stops have no code. True?**

True. In the morning-plant-pulse skill of Claude for Manufacturing, the `by_code` downtime ranking never holds `Other` or a blank code. The count of uncoded events out of all events, `uncoded_events` of `events`, is stated first as its own finding instead.

The skill always shows both rankings from the `downtime` key of `pulse_model.json`: `by_asset` and `by_code`. Each is ranked by minutes (`rank_minutes`) and by events (`rank_events`), with ranks that run 1, 2, 2, 4. An ongoing stop counts as an event with no minutes.